**Q: This is driving me up the wall. I can see the phrase right there in Word, but searching `word/document.xml` finds nothing. Where did my text go?**

It's there, in pieces. Word splits text across many `<w:r>` elements, called runs, because of things like revision ids and spell-check markers, so a visible phrase often isn't a contiguous string in the XML. Anthropic's docx skill includes `merge_runs.py` for this. The script merges adjacent, identically formatted runs in `word/document.xml` and changes neither the content nor the rendering. It accepts an unpacked directory or a `.docx` file directly:

```bash
python scripts/merge_runs.py unpacked/
python scripts/merge_runs.py doc.docx -o merged.docx
```